Organizations with many Claude Code users can have more records for a day than fit in one response, and usage keeps arriving while those responses are fetched. The Claude Code Analytics API, an Admin API for daily aggregated metrics, handles both problems without gaps or duplicates. It hands the client a token marking the position of the last record and holds the data boundary steady for the whole run of requests. The mechanism is called cursor-based pagination, and the token is the cursor delivered in `next_page`.